**The organization admin portal in Claude for Government**

An agency that uses Claude for Government has a tenant, and a tenant can contain more than one organization. The organization admin portal is the tool for running exactly one of those organizations. Its scope is that organization's people, seats and settings: users, roles, seat tiers, usage, billing and Config. It is meant for organization owners. A person responsible for several organizations across the agency works in tenant administration instead.

Two attributes describe each member, and they answer different questions. The *role* governs what the member can manage. The *seat tier* governs which models the member can use and how much. A question about administrative control is therefore a question about the role, and a question about model access or usage allowance is a question about the seat tier.

Entry to the portal follows from the role. Members whose role in the organization is **Owner** or **Primary Owner** can reach it. Someone who holds the standard **User** role does not see it and is redirected to their personal account page.

The portal also has a boundary that new owners should learn early. Single sign-on and the SCIM provisioning connection are configured for the tenant, so they are found on the tenant portal's Identity and access page and not in the organization admin portal. The routing rules that place people in a particular organization are kept on that same page, and tenant administrators manage them. An owner decides the roles and seat tiers of the people in the organization, while single sign-on, provisioning and routing are handled one level up.